A large piece of reasoning summary appears at once, the output goes quiet for a while, and then more content shows up. A developer who sees this pattern in a Claude API stream with summarized thinking, for example on Claude Opus 5.6, is seeing normal delivery. Thinking can be sent in big chunks separated by pauses, which is the bursty behavior of streaming thinking summaries.